**`modelPrefer1mContext` in Claude Desktop**

`modelPrefer1mContext` is a boolean managed configuration key described as "Default to 1M context". Claude Desktop first shipped it in v1.28929.0, released on 2026-08-11. That spelling is the MDM key name, used for plist or registry deployment. In JSON, which serves local-file and bootstrap remote configuration, the name is shorter and is nested under `models`:

```json
{
  "models": {
    "prefer1mContext": "<boolean>"
  }
}
```